### Eligibility lists and enforcement data for user profiles in PHP

Listing, retrieving and downloading eligibility lists became possible in the Anthropic PHP SDK on 2026-12-07, with version 1.18.0. The same change allowed filtering a listing by enforcement status and exposed `enforcement_status`, `enforcement_actions`, `programs` and `policy_attestations`. All of this landed on the beta user profiles resource. After the change, that resource matched the fields of its generally available counterpart, with `policy_attestations` as the extra, kept its method for the enrollment URL, and sent no beta value by default.